**Slint AI Plugins is just a docs connection, nothing else?**

No, the docs connection is one of two parts. The Claude marketplace listing for Slint AI Plugins shows two components under "What's included." The first is Slint Docs, which connects to docs.slint.dev. The second is a component named `slint`, written in lowercase.

The two are described differently. For Slint Docs, the listing gives the address it connects to. For `slint`, the listing says when to use it: while writing, editing, debugging, or reviewing `.slint` UI code, or while wiring that code to Rust, C++, JS or Python. Both components are part of the same plugin, whose stated purpose is to enhance Claude's ability to work with, debug, and build Slint GUI applications.